**`processed_at` as the filter for listed confirmations**

`processed_at` is the field to check on a `user.tool_confirmation`, the event that approves or denies a tool call, when you read a Claude Managed Agents session through `events.list()`. A confirmation that has a `processed_at` counts. One that lacks it doesn't, so your client should not treat it as grounds for running the custom tool it refers to.